Claude's text editor tool lets developers reproduce much of what an AI-powered code editor does, but inside their own applications built on the Claude API. It also gives them fine-grained control over how Claude interacts with the file system. Claude only requests operations such as viewing, creating or editing files, and the developer writes the functions that handle those requests.